Defining a tool for Claude in Python does not require writing the tool schema by hand. The Anthropic Python SDK supports tool use (function calling) with helpers that let an ordinary function serve as the tool: the schema is generated from its signature and its docstring. The decorator that does this is `@beta_tool`.

```python
from anthropic import Anthropic, beta_tool


@beta_tool
def get_weather(location: str) -> str:
    """Get the weather for a given location.

    Args:
        location: The city and state, for example, San Francisco, CA
    Returns:
        The weather condition.
    """
    return "Sunny"
```

The import line brings in both the `Anthropic` client class and the decorator.